"We never turned reasoning on, so that part of the upgrade doesn't concern us," says the developer of a toy shop's gift finder, which runs on Claude Opus 4.7. Its Messages API requests contain no `thinking` field, and its responses have never included any reasoning content.

The assumption stops holding at Claude Opus 5.6. On Claude Opus 4.8, 4.7, 4.6, 4.5 and 4.1, thinking is off unless a request asks for it. On Claude Opus 5.6 (`claude-opus-5-6`), thinking is on for every request, and omitting the field leaves adaptive thinking active. Any response, even one to a short question about a birthday present, can open with `thinking` blocks ahead of the text.

The gift finder therefore needs to select content blocks by their `type` instead of their position, and to allow for thinking tokens, which count toward `max_tokens` and are billed as output tokens.